**Provider rate cards in a Claude eval estimate**

A rate card lists a provider's per-token prices. It is needed when estimating the cost of an eval for an app that runs Claude on Bedrock, Vertex or another provider. Anthropic's first-party prices do not necessarily apply there, so the token counts measured in the pilot (the initial trial run) are multiplied by the prices on that provider's rate card.